**Browser use tool: what happens after results are returned**

The browser use tool (`browser_toolset_20260801`) on the Claude API continues a task across as many turns as it needs. Once your application returns results, a supported model such as `claude-opus-5-6` reads them: page text, accessibility trees, screenshots, and tab state. If it needs more, it returns further member calls, meaning additional browser actions, which your application runs and answers as before. When the task is complete, it sends a text response to the user instead.